Sales reps using a CRM add-on want a button that produces a short slide deck on a topic. So far the add-on asks Claude for bullet points, and reps paste them into slides by hand.

Anthropic's pre-built `pptx` Agent Skill lets Claude create the presentation file itself. An Agent Skill is a package of task-specific instructions and files, and on the Messages API it runs through the code execution tool inside a container. The Python call with Claude Opus 5.6 needs no beta header:

```python
response = client.messages.create(
    model="claude-opus-5-6", max_tokens=16000,
    container={"skills": [{"type": "anthropic", "skill_id": "pptx", "version": "latest"}]},
    tools=[{"type": "code_execution_20260521", "name": "code_execution"}],
    messages=[{"role": "user", "content": "Create a 3-slide presentation on X"}],
)
```

The `container` argument picks the skill, and `tools` gives it the means to execute. The `.pptx` file is written in the container, and the response carries its file ID for download through the Files API.